**`AnthropicVertex` rejects an option it used to tolerate**

*Moved our TypeScript packages to v1 and now I get an `AnthropicError` over a credential option. How do I know which ones are allowed?*

In the TypeScript v1 packages, released for Claude API version `2026-10-21`, each cloud platform client accepts only its own platform's credentials. The AWS, Bedrock, and Foundry clients and `AnthropicVertex` throw an `AnthropicError` when given a credential option they don't authenticate with. `AnthropicGoogleCloud` already behaved like this, so it hasn't changed in that respect.

To see what a particular client refuses, read the doc comment on its constructor, which lists the rejected options. Remove those from the object you pass in and keep only what that platform uses.